When several admin sources give Claude Code different values for an ordinary string, number or Boolean, like `model` or `cleanupPeriodDays`, the highest-ranked source that sets the key decides. Two sandbox keys are likewise adopted in one piece from the highest source that defines them, with nothing mixed in from lower sources' entries or fields: `sandbox.ripgrep` and `sandbox.credentials.awsPairs`, on v2.1.257 or later. These rules belong to the `"merge"` mode of the managed setting `managedSourcesBehavior`, which is available from v2.1.242.